A media-monitoring firm pushes a heavy stream of articles through `claude-opus-5-5` each morning and wants to flip it all to `claude-fable-5-2`. Its organization is on a legacy zero data retention (Legacy ZDR) arrangement. Two checks come ahead of the switch.

Retention is first, before anything else. Claude Fable 5.2 requires 30-day data retention and isn't available under Legacy ZDR unless Anthropic expressly authorizes it. The firm enables 30-day retention for the workspace or confirms eligibility with its Anthropic account team. Without that, every Claude Fable 5.2 request on the Claude API returns a 400 `invalid_request_error`.

Capacity is second. Claude Fable 5.2's rate limit is separate from Claude Opus 5.5's and has lower token limits at each tier, so the developer compares the morning peak against it before moving production traffic.